**`tool_source` in `claude_code.tool_decision`**

`tool_source` records a tool's provenance on Claude Code's OpenTelemetry event `claude_code.tool_decision`. It is always present and takes one of a closed set of values authored by the CLI:

- `"builtin"` covers the CLI's own tools.
- `"mcp"` covers MCP (Model Context Protocol) servers generally.
- `"sdk_host_builtin_mcp"` covers a server that Claude Desktop provides in-process, including connectors and servers a user added in the app, in a session that Claude Desktop owns.